# Review: proposed Claude Code permission rules for an MCP server

A teammate proposed these Claude Code permission rules for an MCP server named `docs`, which provides skills, tools, and resources. The `Skill(mcp__docs__*)` form requires Claude Code v2.1.331 or later.

| # | Stated goal | List | Rule |
| :- | :- | :- | :- |
| 1 | Block every skill from `docs` | `deny` | `Skill(docs:pdf)` |
| 2 | Cut off everything from `docs` | `deny` | `mcp__docs` |
| 3 | Confirm each skill load | `allow` | `Skill(mcp__docs__*)` |
| 4 | Stop resource reads from `docs` only | `deny` | `ReadMcpResourceTool` |

**Row 1 is too narrow.** `Skill(docs:pdf)` denies the `pdf` skill alone. Denying `Skill(mcp__docs__*)` blocks all of the server's skills, typed commands included. Either way, ordinary resource reads continue.

**Row 2 falls short of "everything."** `mcp__docs` in `deny` blocks the server's skills and its tools, but normal resource reads from it still go through.

**Row 3 is in the wrong list.** A prompt on every load comes from putting `Skill(mcp__docs__*)` in `ask`. In `allow`, the rule does the reverse and approves all versions of the server's skills. An `allow` rule also belongs in user or managed settings, and it works only for managed servers and servers added at user or local scope. If `docs` is a connector, a plugin server, or defined in `.mcp.json`, the rule doesn't work.

**Row 4 is wider than intended.** Denying `ReadMcpResourceTool` does close the gap left by rows 1 and 2, but it blocks resource reads on every server. It also blocks the supporting files of any MCP skills you allow.